Unrecognized event types in Inference hooks (Claude Enterprise only) still need a verdict. When a frame's top-level `type` is new to your AI security server, respond with HTTP 200 and an allow:

```json
{
  "action": "allow"
}
```

An error status would count as a webhook failure, and sustained failures trip the circuit breaker that stops enforcement. This fallback has a consequence: a server without rules for the file frame allows every file, so update it before an Owner turns on **Check files**.